A county library's e-book lending service has spent weeks testing its ticket router, which is built on the Claude API. Every test so far examines the language model itself, and the head of patron services wants figures that she could also have collected when staff sorted messages by hand.

Ten general support metrics can serve here, because they are useful regardless of whether an LLM is used: routing accuracy, time-to-assignment, rerouting rate, first-contact resolution rate, average handling time, customer satisfaction scores, escalation rate, agent productivity, self-service deflection rate, and cost per ticket.

The developer sits down with the support team, picks from this list, and gives each choice a measurable benchmark, threshold, or goal. These metrics go alongside the LLM-specific criteria, such as classification consistency and edge case handling, so the library judges both Claude's classifications and the support operation around them.